Better understanding of emerging patterns is the second priority that Uber's Chief Information Security Officer, Philip Martin, named for defenders securing AI systems. Speaking to Anthropic for an interview published October 13, 2026, he described a cycle at Uber. The team looks at trends in model behavior, in many cases with the assistance of LLMs, and discovers new behaviors as they appear. It builds safeguards against them back into the real-time platform. Further behaviors then emerge "because constraints create new behaviors," and the team finds those too.